Everything the coding agents of a dog-walking marketplace need is already in the repository. The developer wants them off the web but still able to change code and run tests, and has started listing every allowed tool by hand.

In Claude Managed Agents (beta), it is shorter to keep `agent_toolset_20260401` and disable two tools by name. For the lead agent, in the Python SDK:

```python
tools=[{"type": "agent_toolset_20260401",
        "default_config": {"permission_policy": {"type": "auto"}},
        "configs": [{"name": n, "enabled": False} for n in ("web_fetch", "web_search")]}]
```

A test-writer specialist takes the same `configs` and also spells out `"enabled": True` in its default:

```python
tools=[{"type": "agent_toolset_20260401",
        "default_config": {"enabled": True, "permission_policy": {"type": "auto"}},
        "configs": [{"name": n, "enabled": False} for n in ("web_fetch", "web_search")]}]
```

Each list goes into that agent's own `client.beta.agents.create(...)` call, since every agent in a multiagent session uses the tools from its own config.